**Design note: turning a local Claude Code channel prototype into a team chat bridge**

**Background.** Our prototype is a TypeScript channel, meaning an MCP server that pushes messages into a Claude Code session and carries responses back. Channels are in research preview, and on Team and Enterprise the organization must explicitly enable them.

**One outbound function.** In the prototype, chat answers and approval prompts leave through the same `send()` function, which broadcasts on the `/events` stream:

```ts
// in the reply tool handler
send(`Reply to ${chat_id}: ${text}`)

// in the permission request notification handler
send(
  `Claude wants to run ${params.tool_name}: ${params.description}\n` +
  `${params.input_preview}\n\n` +
  `Reply "yes ${params.request_id}" or "no ${params.request_id}"`,
)
```

We keep this structure. A real bridge would POST to the chat platform instead of writing to `/events`, and because both handlers share `send()`, that change is made in one place.

**Reference code.** For pairing flows, reply tools and file attachments, we will read the complete servers under `external_plugins` in the GitHub repository `anthropics/claude-plugins-official`.

**Installation.** The bridge ships as a plugin in our own marketplace. Teammates run `/plugin install` to get it, then turn it on for a given session with `--channels plugin:<name>@<marketplace>`.

**Approval.** Until it is allowlisted, a channel from our own marketplace needs `--dangerously-load-development-channels`. We will ask an admin to put the plugin in the organization's `allowedChannelPlugins` list. That list takes the place of the default Anthropic allowlist instead of extending it, so the request will also name any `claude-plugins-official` channel plugins that the team uses.